**I've got a Zoom Video SDK session ID. What's the math to turn it into participant-minutes?**

In the Zoom plugin's minutes-calculation guide (anthropics/knowledge-work-plugins), you first fetch `GET https://api.zoom.us/v2/videosdk/sessions/{sessionId}/participants` with `page_size` set to 300. For every participant `p` in `response.data.participants`, the sample converts `join_time` and `leave_time` to JavaScript Date objects, subtracts them and divides by 1000 and then 60:

```javascript
const joinTime = new Date(p.join_time);
const leaveTime = new Date(p.leave_time);
const durationMinutes = (leaveTime - joinTime) / 1000 / 60;
```

Each result is rounded to two decimals with `Math.round(durationMinutes * 100) / 100`. Summing those values gives the session's participant-minutes, the unit that the guide says Video SDK is billed in.